Who performed an operation? Anthropic's beta API for memory stores answers that question with one of four actor types: `BetaManagedAgentsSessionActor`, `BetaManagedAgentsAPIActor`, `BetaManagedAgentsUserActor` or `BetaManagedAgentsServiceAccountActor`. The type that covers all four alternatives is called `BetaManagedAgentsActor`, and any value of it is one of those four.